# Four misconceptions about moving to Claude Platform on AWS

Teams that already call the first-party Claude API, billed by Anthropic, often carry these assumptions into a move to Claude Platform on AWS.

**"We can convert our current organization."**
No in-place conversion exists. Signing up in the AWS Console always provisions a new Anthropic organization tied to the AWS account. It stands apart from every organization the company already has with Anthropic, including a Claude Enterprise organization procured through AWS Marketplace.

**"Our keys and workspaces will be waiting for us."**
API keys, workspaces, and Claude Console settings stay with the old organization. You create workspaces again in the new one, and applications switch to Claude Platform on AWS authentication.

**"A new platform means rewriting our request code."**
Claude Platform on AWS serves the Claude API at `/v1/{endpoint}`, so requests and responses keep the shapes they have on the first-party API. Three things change: the base URL, the authentication method, and an `anthropic-workspace-id` header on inference and resource requests. Some platform features do differ, so check the ones your application depends on.

**"Everything has to switch at once."**
The old and new organizations are independent and can handle traffic side by side. A team can move one workload, then another, until the new organization carries all of it. The existing organization keeps its current billing throughout that period, separate from the new one.